A paralegal at an outdoor apparel company has a handful of lookalike brand names from a preliminary search and needs to hand the attorney something consistent to review. The `/ip-legal:clearance` skill, a trademark first pass in the ip-legal plugin of Anthropic's claude-for-legal repository, tells Claude to capture six things for each similar mark found or supplied:

1. The mark, with exact characters and any stylization.
2. Its source, such as a TESS registration number, Madrid designation, state registry, case citation, domain or social handle.
3. The classes and goods-services description from the register.
4. The owner.
5. The status.
6. The first-use date, if available.

The aim is to find potentially confusingly similar prior marks. Whether confusion is likely remains the attorney's call, and the skill never concludes that a mark is clear.